Each Monday, a product manager named Aiko retypes the same instructions asking Claude for an industry news roundup. She has considered leaving her office computer on over the weekend so something could run early.

Scheduled tasks in Claude Cowork cover this. Cowork is the feature on paid Claude plans where Claude carries out multi-step work, and a scheduled task is one she creates and saves so it can be reused. Claude can run it on demand whenever she wants, or automatically on a cadence of her choosing, such as her weekly roundup.

Scheduled tasks run in the cloud with no device online, so her computer can stay off. Aiko creates the roundup task once, saves it, picks the cadence, and Claude completes the work automatically.